**Q: Once Claude compiles our policy into JSON rules with the Claude Cookbook moderation pipeline, enforcement is fully mechanical and covers every clause. Correct?**

No, and "Content policy enforcement with Claude" has two limits you should keep visible. Rules marked `uses_llm_fields` rest on model judgment: the engine evaluates them deterministically, but the value they test was judged by Claude during extraction. The notebook's sign-up bonus rule is one example:

```json
"uses_llm_fields": true,
"when": {"field": "signup_bonus_over_1000", "op": "eq", "value": true}
```

Second, policy clauses in the ruleset's `uncompilable` list did not become rules. Enforcing them takes systems this pipeline doesn't have.